A bookstore owner has received monthly reports before that were three unrelated documents clipped together, and she had to work out the story herself. The close-month skill in Anthropic's small-business plugin tells Claude to "Merge, do not staple" when assembling the close packet from the reconciliation, P&L narrative and cash forecast. The packet reads in a set order: what the month was, what the books say, what the next 90 days look like off those books, and what is still open. The skill's example for a business called Okonkwo Mechanical shows the merged style: "April closed at USD 84,200, up 6% on March. Margin held at 38%. Two receipts outstanding. The 30-day forecast is USD 11,400 net at the midpoint — Rosewood's USD 12,400 is the swing."